**`\RuntimeException` from a Claude API stream in PHP**

PHP's `\RuntimeException` is what a connection reset raises in mid-stream when the Claude API PHP SDK runs on Guzzle 7. More generally, a dropped stream produces the HTTP client's own exception or none at all, and the SDK's `APIException` doesn't cover it. If the server closes the connection partway, the stream simply ends without an error, so confirm that a `message_stop` event came through.

```php
try {
    // read the stream, noting whether message_stop arrives
} catch (\Anthropic\Core\Exceptions\APIException $e) {
    // SDK errors
} catch (\RuntimeException $e) {
    // connection reset with Guzzle 7
}
```